**Scripts that outlast a stopped agent**

Runtime can keep adding up after the agent has stopped. In Claude Managed Agents with async tools, an error or a refusal may halt the agent yet leave the scripts it started open, working or paused by the server because much output is unread. Working scripts accrue runtime, and paused ones can. Errors surface as `session.error` events. A refusal shows only on an idle, even a `requires_action` one, as `stop_details.type` equal to `refusal`, and that idle is not guaranteed. If the session stays `running` with no activity, try a `user.message`, or end the scripts with `user.interrupt`.